The spring conference is over, and Lena, an events coordinator, wants Claude's setup cleared from the planning channel in Slack. She asks her admin what would be lost and whether the team's conversation would survive.

The admin would use Remove Slack Channel in the Claude Tag beta API:

```
DELETE /v1/organizations/claude_tag/slack_channels/{id}
```

The request deletes the channel's stored settings and its Bundle Targets at once. In the background it then deletes the channel's sessions and their transcripts, its memory, its routines and the artifacts published from it. None of this can be restored, so Lena has to be certain before the request is sent. The channel in Slack and its messages are unchanged, so the team's discussion stays where it is.